**I'd heard that screenshots and page text rule out ZDR, so the browser toolset can't qualify. Is that right?**

No. Claude's browser use tool (`browser_toolset_20260801`) is eligible for zero data retention (ZDR). The eligibility has one stated condition: restrictions apply to the models that Anthropic designates as Covered Models, so check whether the model you plan to call is one of them.

The screenshots, page text, and tab state that your application returns to Claude count as API request content. They follow your ZDR arrangement if you have one, and the standard retention policy if you don't. The browser session, downloads, and uploaded files stay in your own environment.